**Prompt functionality in an MCP client**

Prompt functionality is the part of a Model Context Protocol (MCP) client that works with the prompts an MCP server defines. A prompt here is a set of user and assistant messages. Implementing this functionality gives the client two abilities. It can list every prompt that the server makes available, and it can retrieve one specific prompt with its variables filled in. In a Python client, these two abilities are written as a `list_prompts` method and a `get_prompt` method.